Zero CPU overhead for rendering is the headline performance claim that the partner-built Zoom plugin, kept in Anthropic's knowledge-work-plugins repository, makes for one of the two Zoom Video SDK rendering paths on Windows. On that path all optimization is left to the SDK, and resizing the window causes the video to scale on its own. The Windows Video SDK guide attributes these traits to the SDK-rendered option, the Canvas API.